A photo printing service is preparing per-agent OAuth tokens for its order-status agent. A reviewer reads the host list and spots a bare `mcp.example.com`, which is a new private host in a DNS zone that the company controls.

Setting up workload authorization grants (beta) on self-hosted Claude Managed Agents includes a check of all host entries, and three cases need action:

- **An entry with no port** in `mcp.allowed_hostnames` allows every port. Name each port in use, as in `mcp.example.com:443`.
- **A new private host** whose DNS records you control is also listed under `mcp.private_hostnames`. That list takes the name with the port left out, so the entry is `mcp.example.com`.
- **`CMA_MCP__ALLOWED_HOSTNAMES` being set** overrides the settings file, even when the variable is empty. Change the variable as well as the file.

The first two cases apply to the reviewer's entry, and the third requires a look at each server's environment.